**Design note: showing withheld content in a viewer for Compliance API local sessions**

A transcript viewer built on the Compliance API's local session messages endpoint (GET `/v1/compliance/apps/sessions/local/{local_session_id}/messages`) meets several gaps that look alike on screen. Each message's `provenance` field tells them apart, and the viewer should label them separately.

**Turns past the retention boundary.** These arrive as one leading placeholder with provenance type `content_unavailable` and reason `retention_elapsed`. The placeholder represents every pre-boundary turn, so the viewer should draw it as a collapsed span and not count it as a single turn.

**Re-sent history that cannot be dated.** A request may re-send earlier turns as history. When those turns cannot be dated against the child organization's data-retention period, the endpoint withholds them and emits a message with provenance type `synthetic_marker`. This occurs only when the organization's retention period is finite. The new user input that follows the request's last assistant turn is unaffected and displays normally.

**Other markers.** The `synthetic_marker` type also covers a prompt history that diverged from what was captured and a `system` field that was present but is not shown. The endpoint writes these messages itself, so the viewer should style them as notices and display their text, which names the cause. A mismatch notice needs neutral wording, because normal request or client processing can trigger it, not only client modification.

**Unavailable keys.** The `content_unavailable` reason `cmek_key_revoked` has a cause other than age. The content is encrypted under the organization's customer-managed key, which is unavailable. Its label should mention the key, so that readers do not mistake it for a retention gap.